Her forecast ends after five years, but the company will keep generating cash, so a research associate needs a value for everything beyond the final year and a sensible growth assumption.

That figure is the terminal value. In Task 3 (Valuation Analysis) of the initiating-coverage skill, from Anthropic's anthropics/financial-services repository, the preferred method is perpetuity growth:

```
Terminal Value = FCF(2029) × (1 + g) / (WACC - g)
```

FCF(2029) is the final-year unlevered free cash flow from the model, and WACC is the weighted average cost of capital. The perpetual growth rate g is typically 2.0-3.0%, should not exceed long-term GDP growth, and is 2.5% in the base case.

The skill's example uses FCF of $500M, g of 2.5% and WACC of 10.8%, giving $512.5M / 0.083 = $6,175M. An exit multiple method is available as the alternative.